A data analyst at an online bookstore plans to pull past support figures into a dashboard and hopes that one permission will open all of them. In the Zoom plugin's granular OAuth scopes reference, the Zoom Contact Center group called Reports V2 (CX Analytics) shows otherwise. Each historical dataset endpoint has its own scope, the permission string an app requests, in the form `contact_center:read:dataset_<name>:admin`.

Seven such scopes are listed:

```
contact_center:read:dataset_queue_performance:admin
contact_center:read:dataset_flow_performance:admin
contact_center:read:dataset_disposition:admin
contact_center:read:dataset_agent_timecard:admin
contact_center:read:dataset_engagement:admin
contact_center:read:dataset_outbound_dialer_performance:admin
contact_center:read:dataset_agent_performance:admin
```

The analyst picks one scope per dataset that the dashboard reads. A view that calls List historical queue performance dataset data and List historical agent timecard dataset data needs the first and fourth lines. The Zoom plugin is a partner-built Claude plugin in Anthropic's knowledge-work-plugins repository.